**Calling Create User Profile with curl**

Create User Profile, the Claude API operation that registers one of a platform's end customers, can be called from a shell with curl. The command posts a JSON body to `https://api.anthropic.com/v1/user_profiles` with three headers, reading the key from the `ANTHROPIC_API_KEY` environment variable. The body here names the customer, leaves `metadata` empty and supplies five details about the account.

```bash
curl https://api.anthropic.com/v1/user_profiles \
    -H 'Content-Type: application/json' \
    -H 'anthropic-version: 2026-10-21' \
    -H "Authorization: Bearer $ANTHROPIC_API_KEY" \
    -d '{
          "external_user_details": {
            "account_status": "active",
            "country": "US",
            "entity_type": "business",
            "onboarded_at": "2024-11-02T08:15:00Z",
            "reference_id": "user_12345"
          },
          "metadata": {},
          "name": "Example User"
        }'
```